**A paid invoice shows as open: stop before approving**

When Claude's list of overdue invoices includes one the owner knows was settled, the right move is to halt and resolve the discrepancy before any reminder is sent. Mismatches like this surface through two quick tests: comparing one well-known customer's line with the business's records, and looking through the list for entries that shouldn't be there. Verifying against known facts before approval is the habit recommended for every skill in the Claude Small Business plugin, offered on Pro, Max, Ultra, Team and Enterprise plans.